**Q: I'm new to the Claude API in Python. To get the answer at the end of my zoom-tool loop, can I just read the last item of the response's content?**

Reading only the last item can lose the answer. A message's `content` is a list of blocks, each with a `type` such as `text` or `tool_use`. Long answers can arrive in several text blocks, and the answer is not always in the last one. The Claude Cookbook zoom-tool recipe therefore keeps every text block and joins them with newlines:

```python
final = runner.until_done()
answer = "\n".join(block.text for block in final.content if block.type == "text")
```

In that snippet `runner` is the object returned by the beta `client.beta.messages.tool_runner(...)`, and `final` is the last message of the run. The `block.type == "text"` filter skips tool-call blocks. The recipe also tests `answer.strip()` to detect a run that produced no text at all.